An agency is switching vendors and needs its old content app to stop charging Claude usage to the company today. The Billing member handling it asks how fast the cutoff is and whether she will lose the spending records she needs for month-end.

The app is connected through linked billing, the beta feature that links a Claude Console organization to a third-party app. Once she unlinks it on the Linked platforms page, new calls usually stop within about 10 seconds. Calls already running finish and are billed to the organization, so a small charge can still follow the unlinking.

Her records are safe, because past usage stays in Usage and Billing. If the agency later returns to the old vendor, linking the app again requires approving the connection again, which a user with the Admin or Billing role does.